Teams that record dependency licenses have entries to edit when upgrading a Claude SDK or the `ant` CLI to the first versions using API version `2026-10-21`, although the license change itself calls for no code edits. Older versions keep the MIT License. From those first `2026-10-21` versions onward, the license is the Apache License, Version 2.0.